# Design note: what users see and press in a Claude Code mod form

This note describes terminal behavior for a Claude Code mod pane that holds `Input` text fields and a `Select` picker. Both are controls, and the user moves between controls with Tab.

**Focus is visible on a text field.** An `Input` at rest displays its label and its placeholder. Giving it the focus makes the label bold, brings up a cursor, and shows the `submitLabel` text after `⏎`. With `submitLabel: 'save'`, the user sees the return sign followed by `save`. The placeholder goes away as soon as typing starts, so wording that the user needs throughout belongs in the label.

**Enter submits, including in tall fields.** An `Input` with `rows` set to 2 or more holds several lines, on Claude Code v2.1.301 or later. Enter still submits it in the terminal. A line break takes a backslash followed by Enter, or Shift+Enter where the terminal emulator supports it, matching the keys of the Claude Code prompt.

**Arrow keys cross field boundaries.** Inside a multi-line field, Up and Down step through the rows. From the first row and the last row, they move on to the previous or next control.

**Height has a ceiling.** The field takes the rows it was given, but never more than the height of the pane or band where it's drawn. Overflowing text scrolls within the field while that field is focused.

**A picker has two states.** A closed `Select` shows its label and the current option. An open one lists the options with one marked. When the user picks, the list closes and the picked option shows as current.